**Reviewer's briefing: v1 TypeScript MCP server code**

This briefing is for reviewing a Model Context Protocol (MCP) server against the Node/TypeScript guide in the mcp-builder skill of Anthropic's anthropics/skills repository. The guide applies only to projects that already depend on v1 of `@modelcontextprotocol/sdk`.

**Asynchronous code.** Network requests and I/O should always use async/await. The guide calls `.then()` chains harder to read and maintain, and prefers this form:

```typescript
async function fetchData(resourceId: string): Promise<ResourceData> {
  const response = await axios.get(`${API_URL}/resource/${resourceId}`);
  return response.data;
}
```

**Typing.** The guide's seven practices translate into seven questions:
- Is strict mode enabled in tsconfig.json?
- Does every data structure have an interface?
- Has `any` been replaced by proper types or `unknown`?
- Do Zod schemas validate external data at runtime?
- Are complex type checks written as type guard functions?
- Does error handling always use try-catch with proper error type checking?
- Do `?.` (optional chaining) and `??` (nullish coalescing) handle null safety?

**Shared helpers.** The guide's complete example keeps API plumbing in two functions. `makeApiRequest<T>` sends axios requests with JSON headers and `timeout: 30000`, in milliseconds. `handleApiError` reports permission denied for 403, resource not found for 404, rate limit exceeded for 429, and a timed-out request for `ECONNABORTED`. A constant, `CHARACTER_LIMIT = 25000`, sets the maximum response size.

**Registration.** The example passes `server.registerTool` a name, an object holding `title`, `description`, `inputSchema` and `annotations`, and a handler. Its search tool sets three annotations to `true` (`readOnlyHint`, `idempotentHint` and `openWorldHint`) and sets `destructiveHint` to `false`.